The session read action on Claude Platform on AWS, `GetSession`, authorizes streaming as well as ordinary reads of a Claude Managed Agents session. Two streaming routes depend on this AWS IAM action, one for a session and one for a thread within it:

```text
GET /v1/sessions/{id}/events/stream
GET /v1/sessions/{id}/threads/{id}/stream
```

The same grant covers the non-streaming `GET` routes for the session's events, its resources, its threads and the events of a thread.